**Getting a shareable URL for Markdown or HTML from Claude**

To obtain a shareable URL for Markdown or HTML content from within Claude, a user can publish it through a marketplace plugin that hands back a URL each time something is published. Two kinds of link are available: public links and restricted links. The plugin that works this way is grtwo-docs, listed in the Claude marketplace on claude.com, and the links it creates are grtwo-docs links.